**Alternatives to a prefill in the Messages API**

A prefill is an `assistant` message placed last in `messages` so that Claude continues it. Only Claude 4.5 and earlier models that aren't retired accept one, and all other models return a 400 error. To replace a prefill, end `messages` with a `user` message, then pick an approach by the result you want. Structured outputs produce JSON that follows a schema. A system prompt instruction covers another output format or a direct answer with no preamble.